How does the restored database of self-hosted Claude Managed Agents get fresh statistics for PostgreSQL to plan queries with? You rebuild them yourself right after swapping the databases, by running `ANALYZE` on the database that now has the original name. A Docker Compose stack does it through the `postgres` container:

```bash
docker compose exec -T postgres sh -c 'psql -U "$POSTGRES_USER" -d "$POSTGRES_DB" -c ANALYZE'
```

A Kubernetes deployment runs `ANALYZE;` on `<database>` while connected as `<role>`, and any system-table warnings need no action.